To work out what a Claude support chatbot technically requires, first describe how customers should engage with Claude and at which moments. To get a feel for how Claude should sound, how long its replies should run, and how much detail they should carry, try drafting the real wording of the conversation. Anthropic's customer support agent guide calls this planning step defining your ideal chat interaction.